Each session of a repaired Claude Managed Agents agent faces one of two outcomes: its tools get updated, or it gets archived. The second is irreversible and may cost the session its files. Before either choice, sessions that are still running should be interrupted. In a risk detection investigation, this per-session work is the step named **Update existing sessions**.